**dpa-review and the Matter workspaces setting**

The `dpa-review` skill in Anthropic's privacy-legal plugin checks `## Matter workspaces` in the practice-level CLAUDE.md. If `Enabled` is `✗`, which is the default for in-house users, the skill uses practice-level context and the matter machinery stays invisible. If matter workspaces are enabled but no matter is active, the skill has Claude ask: "Which matter is this for? Run `/privacy-legal:matter-workspace switch <slug>` or say `practice-level`."